"Real results" is the fourth and final part of The Enterprise AI Transformation Guide for Life Sciences, which Anthropic offers. It gives before-and-after numbers from four organizations. Every customer example describes the challenge the organization faced, what it built on Claude, and the measured outcome. Those outcomes are reported across documentation time, analysis speed and submission quality.